**Three tool results, one of them late**

Imagine three threads of a workflow run in Claude Managed Agents (beta), each waiting on a custom tool, and one thread gets archived by the server before you reply. Its result can be refused with a 400. If all three results travel in one request, the two valid ones are refused with it, because refusal of a single event applies to the entire request. Sending every tool result, such as a `user.custom_tool_result` event, in a separate request confines the refusal to the late one.